**Q: My handler for Claude batch results only checks for success or error. That covers everything, doesn't it?**

It misses two cases. Each result from the Claude Message Batches API has a `result.result.type` with one of four values: `succeeded`, `errored`, `canceled` or `expired`. An `expired` request should be resubmitted. A TypeScript SDK switch can cover all four, with `client` as your `Anthropic` instance and `messageBatch` as the created batch:

```typescript
for await (const result of await client.messages.batches.results(
  messageBatch.id,
)) {
  switch (result.result.type) {
    case "succeeded":
      console.log(`[${result.custom_id}] Done`);
      break;
    case "errored":
      console.log(`[${result.custom_id}] Failed`);
      break;
    case "canceled":
      console.log(`[${result.custom_id}] Canceled`);
      break;
    case "expired":
      console.log(`[${result.custom_id}] Expired - resubmit`);
      break;
  }
}
```

The `custom_id` on an expired result identifies the original request, so you know which one to send again.